HyperFrames by HeyGen is a connector listed in the Claude marketplace for video editing. Its listing describes it in one line: "Edit videos, build motion effects, hooks and captions with Claude." A user adds it to Claude from the marketplace page and can then work on video through Claude, covering both the edits themselves and added elements such as motion effects, hooks and captions.